**Q: I've run a few vendor batches in Cowork already. Is there a way to get Claude working on several pieces at once?**

Yes. Ask Claude to spin up subagents, which take on separate tasks and run them in parallel within your Cowork session. This suits tasks that are independent, where neither needs the other's result. In vendor onboarding, updating the vendor tracker and generating the contract are a good pair because they don't depend on each other. You could write something like, "Use subagents to update the vendor tracker and generate the contract at the same time." Look through your workflow for steps with that same independence when deciding what to split up.